**`/team-onboarding` in Claude Code**

`/team-onboarding` generates a team onboarding guide from your Claude Code usage history. Claude analyzes your sessions, commands and MCP server usage from the past 30 days, then produces a markdown guide. A teammate can paste that guide as a first message to get set up quickly. For claude.ai subscribers on Team and Enterprise plans, the command can also return a share link that teammates open directly in Claude Code.